`ANTHROPIC_GOOGLE_CLOUD_PROJECT` and `ANTHROPIC_GOOGLE_CLOUD_WORKSPACE_ID` configure the Anthropic CLI (`ant`) for Claude Models on Google Cloud (Anthropic managed). The flags `--google-cloud-project` and `--google-cloud-workspace-id` carry the same two values on the command line. `ant auth login` doesn't apply to this platform, and other credentials available to `ant` can outrank these settings.

```sh
export ANTHROPIC_GOOGLE_CLOUD_PROJECT="your-project"
export ANTHROPIC_GOOGLE_CLOUD_WORKSPACE_ID="your-workspace-id"
```